By default, asking Claude Tag something in a group DM that contains a Slack guest yields the guest notice rather than an answer, in a workspace outside Enterprise Grid. That is the **Restrict** value at work. Claude answers under **Full access**, and it operates with channel-only access under **Channel only**. These three values belong to the setting **How should Claude work in channels with guests**, read from the workspace's page or the **Slack** page.